**More than 20 seconds of margin, or the first event**

Suppose a Claude apps gateway at v2.1.229 or later forwards Claude Code requests to an upstream that isn't `provider: anthropic`, and that upstream needs at most 30 seconds to return response headers. The client timeout then has to exceed 50 seconds, because such upstreams call for over 20 seconds beyond their slowest headers. A different measure applies to `provider: anthropic` upstreams and to any gateway older than v2.1.229: exceed the longest wait for the upstream's first event. The Claude Code value sized by both rules is `API_TIMEOUT_MS`.